A fund controller asks Claude to adapt Anthropic's fund administration plugin so that it uses her team's wording for variance commentary, the notes that explain why figures changed. Claude finishes and displays the result in the conversation. She is unsure whether anything more is needed to keep the tailored version.

One step remains. When Claude customizes one of Anthropic's financial services plugins for a firm, it shows the result as a file card. Selecting Save plugin adds the customized plugin to her account. The full sequence is short: she asks Claude to customize the plugin for her firm, Claude makes the changes and presents the file card, and she selects Save plugin. The other way to customize a financial services plugin is to edit the plugin files in her own copy of the GitHub repository.